With two or more user-assigned managed identities on an Azure Function, App Service app or Container App, the token request has to pick one through `client_id`. This Python example obtains the Microsoft Entra token for Claude API federation, using `api-version=2019-08-01` and the audience registration's `api://<APP_ID>` URI as `resource`:

```python
import os
import requests

response = requests.get(
    os.environ["IDENTITY_ENDPOINT"],
    headers={"X-IDENTITY-HEADER": os.environ["IDENTITY_HEADER"]},
    params={
        "api-version": "2019-08-01",
        "resource": "api://<APP_ID>",
        "client_id": "<IDENTITY_CLIENT_ID>",
    },
    timeout=5,
)
response.raise_for_status()
entra_token = response.json()["access_token"]
```

The token arrives in the JSON field `access_token`. The URL on these platforms comes from the `IDENTITY_ENDPOINT` environment variable.